Sending a secret to the API without leaving a copy in Terraform state or in a plan is possible for vault credentials, even though Terraform stores other configured values in plain text. Declare the variable that holds the secret as ephemeral:

```hcl
variable "vault_secret" {
  ephemeral = true
}
```

Then use that variable to supply a write-only argument. In the beta Anthropic Terraform provider, the secret arguments of `anthropic_beta_vault_credential` are write-only, with `secret_value_wo` and `token_wo` as two examples.